# Workspace Override or Organization Value: Comparing the Two Origins of a Rate Limit

The Anthropic Terraform provider, which is in public beta, includes a data source named `anthropic_workspace_rate_limits` that lists the rate limits of one workspace. Each entry in its `items` list has a `limits` list, and each limit has a `type` (for example, `requests_per_minute`), a `value` and an `org_limit`. The read-only nested object `items.limits.source` records where `value` comes from. It has two attributes, `organization` and `workspace`.

**`items.limits.source.workspace`**

- It is always `workspace`.
- It means that a workspace-level override is stored for the limiter.
- The limit's `value` is that override. The organization-level figure for the same limiter type appears in `org_limit` for reference, and is `null` when the organization has no limit configured for that type.
- Limiter types with an override are the only ones that the data source lists by default.

**`items.limits.source.organization`**

- It is always `organization`.
- It means that no workspace-level override is stored for the limiter, so the organization's value applies.
- The limit's `value` equals `org_limit`.
- Limits with this origin are listed only when the optional Boolean argument `include_inherited` is `true`.

The difference in visibility affects how a result should be read. Without `include_inherited`, a limiter type can be absent from `limits` even though the workspace inherits a value for it from the organization. Once the argument is `true`, overridden and inherited limiter types appear together, and `source` is the field that tells them apart.